`invalid_client` is the token error handled in the Zoom plugin's guide "Backend Automation with Server-to-Server OAuth". When a token request through the guide's `getZoomToken()` function fails with that error, the example treats the credentials as invalid, logs the error and alerts the operations team to check them.

```javascript
try {
  const token = await getZoomToken();
} catch (error) {
  if (error.response?.data?.error === 'invalid_client') {
    // Invalid credentials
    logger.error('Invalid Zoom credentials');
    alertOps('Zoom integration broken - check credentials');
  }
}
```